**User-defined tool definition: four fields**

A user-defined tool definition is an object in the Claude API's `tools` parameter that describes a tool of your own.

| Field | Content |
| --- | --- |
| `name` | The tool's name, matching `^[a-zA-Z0-9_-]{1,128}$` |
| `description` | Detailed plain text on what the tool does, when it should be used, and how it behaves |
| `input_schema` | A JSON Schema object that defines the expected parameters |
| `input_examples` | Optional array of example input objects showing Claude how to use the tool |